**Q: Does the Claude API have versions? If so, where do I find out what to change when I move between them?**

The Claude API is versioned, and each version has a migration guide. The place to find those guides is the versioning page, `https://platform.claude.com/docs/en/api/versioning.md`, which gives a migration guide URL for every version. Open it, find the version you are moving to, and follow that link. API versions are a separate topic from moving to a different Claude model. Model changes have their own per-model migration guides, listed at `https://platform.claude.com/docs/en/about-claude/models/migration-guide.md`.